**Q: Hi! I maintain a small Claude Code plugin, and after updating I get a warning about its `agent` setting every time I start up. Did the setting stop working?**

It still works. Claude Code 2.1.323 deprecated a plugin's `agent` setting, but did not remove it: the setting still applies. The new part is the warning, which appears in three places. One is at startup, where you noticed it. The other two are the output of these commands:

```bash
claude plugin list
claude plugin validate
```

So the message you see is the deprecation notice introduced in 2.1.323, not a sign that your plugin's `agent` value is being ignored.